The default Workspace on the Claude API can never carry a user profile. A Workspace also can't receive a given profile when its External Key (the customer-managed encryption key attached to it) isn't bound to that profile. Both limits apply to `user_profile_id`, the body parameter that attaches a user profile through Update Workspace at `POST /v1/organizations/workspaces/{workspace_id}`.